**`pushMessages` in the Claude TypeScript tool runner: what has to go in it so a rejected tool doesn't execute?**

Two messages. The TypeScript SDK's tool runner (beta) lets you take over a turn, meaning you answer the pending tool calls yourself. Pass the assistant message the runner yielded, followed by a user message holding your results:

```typescript
runner.pushMessages(
  { role: "assistant", content: message.content },
  { role: "user", content: toolResults }
);
```

`toolResults` needs one `tool_result` for every call in that assistant message. When Claude asked for three tools and you object to one, you still supply all three results. Pushing the assistant turn alone does not block anything: the runner executes the tools anyway. Put a limit on the number of turns, and consider a manual loop if a person approves each call.